An organization on Claude Platform on AWS starts with a retention policy identical to the one for the first-party Claude API. If it wants to move to an arrangement without retention, it asks its Anthropic account representative to turn that on. The arrangement is named Zero Data Retention (ZDR), it comes by request, and having it does not guarantee that all models fall under it.